**I assumed archiving a vault in Claude Managed Agents would kill any session using it. Is that how it works?**

No. In Claude Managed Agents (beta), a session points at a vault (an end user's collection of credentials) through `vault_ids` at creation, and archiving that vault affects new and existing sessions differently. Future sessions that reference the archived vault fail. Sessions that are already running continue.

A running session continuing doesn't mean it keeps the old secrets indefinitely. Archiving purges the vault's secrets, and credentials are re-resolved periodically during a session, so the archival takes effect in running sessions without a restart. In your own code, stop passing the archived vault's ID in `vault_ids`, since those new sessions will fail.